`ContentBlock`, from `com.anthropic.models.messages`, is the element type of a Claude response's `content()` in the Java SDK. Looping over the blocks lets code read thinking and answer text separately: `block.thinking()` holds a value for a thinking block, and `block.text()` holds one for a text block. Here `client` is an `AnthropicClient` and `params` is a `MessageCreateParams`.

```java
for (ContentBlock block : client.messages().create(params).content()) {
    block.thinking().ifPresent(t -> System.out.println(t.thinking()));
    block.text().ifPresent(t -> System.out.println(t.text()));
}
```